`DeletedSkill` is the object returned by the Claude API's Delete Skill endpoint, `DELETE /v1/skills/{skill_id}`. It has three fields. The `type` field gives the deleted object type, which for Skills is always `"skill_deleted"`. The `skill_id` field is a string with the ID of the Skill that was deleted. The third field, `id`, is a deprecated string that always matches `skill_id`.